# Incident review: withdrawing the wait tool after the last call finished

**System.** A reporting agent calls the Claude Messages API with async tools and no message thread. Its report tool first returns a running result (a `tool_result` with `status: "running"`) and later a late result, meaning a further result for the same call.

**What happened.** Once every report call had ended, a cleanup step sent a `tool_removal` block, a mid-conversation tool change, to withdraw the wait tool. The API answered with a 400 `invalid_request_error` containing `must leave the wait tool available after its last message`. Claude was never called, because the API rejects such requests first.

**Root cause.** The team assumed that the wait tool mattered only while a call was in progress. The rule concerns the history: as long as `messages` contain a running or late result, the wait tool has to be available after the last message, even when all calls have ended.

**Repair.** The team appended this `system` message at the end of `messages`, after the last `user` message:

```json
{
  "role": "system",
  "content": [
    {
      "type": "tool_addition",
      "tool": { "type": "tool_reference", "name": "wait" }
    }
  ]
}
```

The wait tool's entry stayed in `tools`. The reference points to that entry, and a `tool_addition` block can't define the wait tool. With no thread in use, the agent keeps the message in `messages` on later requests.

**Ruled out.** The same error appears when a `tool_addition` block defines a custom tool named `wait`, which replaces the wait tool. In that case the reference above restores nothing until the custom tool is renamed in every defining block and in its earlier calls, or its block is removed if Claude never called it. The team's history had no such block.